**Q: My understanding is that unjust enrichment may be off the table when a valid contract covers the same subject. Does the claim-chart skill flag that?**

Yes. The unjust enrichment / quantum meruit template in the claim-chart skill of Anthropic's claude-for-legal repository warns that elements and availability vary significantly. Some jurisdictions do not recognize unjust enrichment as a standalone claim when a valid contract governs the same subject matter, and some require the absence of an adequate legal remedy. The baseline, from the Restatement (Third) of Restitution and Unjust Enrichment, has three elements: a benefit conferred upon the defendant by the plaintiff; the defendant's knowledge of the benefit, in some jurisdictions; and the defendant's acceptance and retention of the benefit under circumstances making it inequitable to retain without payment. The local statement of elements controls.